An agronomy startup asks Claude to work out irrigation schedules from soil readings and weather forecasts. Its developer is moving the service from an earlier Claude generation to a Claude 4.6 model and wants to know whether the settings that let Claude reason before answering should change too.

They should. On Claude 4.6 and later models, the migration step is to replace extended thinking with adaptive thinking. The control for thinking depth also changes: effort now determines how deeply Claude thinks.

In practice, the developer finds where the Claude API request configures extended thinking, switches it to adaptive thinking and chooses an effort for the scheduling task. Making the change at Claude 4.6 also prepares the service for newer models, because Claude 4.7 and later models return a 400 error for the old `budget_tokens` parameter.